**Q: Once each tab of a three-statement model has been checked on its own, how does Anthropic's 3-statement-model skill confirm that the statements actually connect?**

The 3-statement-model skill, part of the model-builder agent plugin in Anthropic's financial-services GitHub repository, has Claude run four cross-statement integrity checks after the individual sheets are validated. Each one must equal zero:

- Balance sheet balance: Assets − Liabilities − Equity
- Cash tie-out: CF Ending Cash − BS Cash
- Net income link: IS Net Income − CF Starting Net Income
- Retained earnings: Prior RE + NI − Dividends − BS Ending RE

IS, BS and CF stand for the income statement, balance sheet and cash flow statement, RE is retained earnings and NI is net income. The retained earnings check is adjusted for stock-based compensation (SBC) or other items as needed.